Priya, a backend engineer, found an older Model Context Protocol (MCP) proposal about how community groups are run and was about to quote it in a team wiki as today's rulebook. A colleague asked whether it was still accurate.

The document is SEP-2149, "MCP Group Governance and Charter Template". A SEP is a Specification Enhancement Proposal, and this one is of the Process type. It was created on 2025-01-15 by David Soria Parra and Sarah Novotny, and David Soria Parra sponsored it. Its status is Final, which means it is preserved as a historical record of the design as it was accepted. Protocol changes made after finalization do not appear in it. Priya can cite SEP-2149 to explain the accepted design, but for authoritative requirements she should point readers to the current MCP specification and its changelog.